Several senior people at a game studio get `431` errors once they sign in, and Farah, the infrastructure lead, is about to ask the identity team to cut down everyone's group memberships. Two checks on her own side come first.

On a Claude apps gateway, `431` means that a request's headers are too large, and the fix starts with the first step that applies:

1. If the gateway is older than v2.1.284, upgrade it. Those versions answer `431` above 16 KiB, while later ones allow 256 KiB.
2. If `limits.max_request_header_bytes` is set, raise the value or remove the key.
3. If neither applies, or `431` continues afterward, have the identity provider (IdP) emit fewer groups.

If Farah does reach the last step, the trimmed groups claim must keep the groups that gateway settings such as `oidc.allowed_groups` name.